**Why a connected client can't switch a session's folder**

Moving a running session to a different folder is no longer something a connected client can do in Claude Code, Anthropic's agentic coding tool. The session remains in its starting folder instead. This restriction applies to Remote Control sessions, and it arrived with Claude Code 2.1.321, the same release that added `--settings <file>` to the `claude remote-control` command.